Hannah is reviewing a pull request for an Electron app with embedded Zoom calls. The change covers what happens when a user closes the meeting view, and it is due to go out in next week's update. She wants a standard to review it against.

The Meeting SDK Electron preflight runbook in the Zoom plugin, part of Anthropic's knowledge-work-plugins repository, groups three items under cleanup and upgrade posture. The app should leave the meeting and release SDK resources cleanly. It should remove listeners and subscriptions during component or app teardown. And the team should re-check quarterly version enforcement windows before release updates.

Hannah checks the teardown code for the first two: a clean leave, released Zoom Meeting SDK resources, and no listeners or subscriptions left attached. The third item goes to the release checklist, where someone re-checks the enforcement window before the update ships.